**How many domain entries fit in a Claude Tag Bundle**

Five hundred is the point at which the Claude Tag API stops adding allow or block rules to a Bundle. Entries that people added count toward that total, so a Bundle with 40 of them has room for 460 more through the API, which is in beta and open only to Claude Enterprise organizations. Once the Bundle reaches 500 domain entries, the next add request fails with status `400` and the code `domain_limit_exceeded`.